# Decision guide: bringing outside material into a Claude API request

Several Claude API features connect Claude to content or systems beyond the prompt text. The right one depends on where the material lives.

**The answer depends on current information from the web.** Use the web search tool. It launched in the API on May 7, 2025, and gives Claude access to up-to-date information from the web.

**An image or PDF already has a URL.** Point to it with a URL source block in the Messages API. Since February 27, 2025, images and PDFs can be referenced directly by URL, so base64-encoding them is unnecessary.

**You hold a file and want to upload it.** The Files API, launched in beta on May 22, 2025, accepts uploads. An uploaded file can then be referenced in two places: the Messages API and the code execution tool.

**The task calls for running code.** Choose the code execution tool. Its first version, released in beta on May 22, 2025, ran Python in a secure, sandboxed environment. Version 2, launched in beta on September 2, 2025, replaced that Python-only tool with Bash command execution and direct file manipulation, including writing code in other languages.

**What you need sits behind a remote MCP server.** Use the MCP connector, which also launched in beta on May 22, 2025. It connects to remote MCP servers directly from the Messages API.

As an example, consider a sales-analysis assistant. It could take a product brochure PDF by URL, receive a sales data file uploaded through the Files API, compute totals with the code execution tool, and look up recent market news with web search. Each of those four needs maps to a different feature.